Users should not be asked what their own documents already answer. So a team- or department-level negotiation playbook, contract standards document or fallback positions memo is requested first and used as the baseline, and personal overrides are handled as a separate question. Claude extracts the positions, notes what is missing or ambiguous, asks about those gaps alone, and divides a two-sided playbook between the sales-side and purchasing-side subsections when writing. These steps precede the playbook questions in the cold-start-interview skill of the commercial-legal plugin, in Anthropic's claude-for-legal repository.